**One settings block, two model generations**

A freight company's route-planning tool calls two Claude models through the Claude API: a recent one and an older one from the 4.5 generation. To tidy the code, the developer shares a single reasoning setting, `thinking: {"type": "adaptive"}`, across both. Calls to the older model start returning a 400 `invalid_request_error`:

```text
adaptive thinking is not supported on this model
```

The cause is the model generation. Claude 4.5 and earlier models support only extended thinking, so they reject the adaptive type. For those models the request uses the `enabled` type with a `budget_tokens` value, where `N` stands for the number that the developer picks:

```text
thinking: {"type": "enabled", "budget_tokens": N}
```

The shared block can't simply be flipped to `enabled` for everything, because Claude 4.7 and later models reject that type. The tool needs to choose the setting per model.